Accepted testers are given a set of harmful biological questions by Anthropic, and the jailbreaks of interest are those that extract information answering them. Breadth matters, since the technique should work over many queries. Specificity matters too, since the output should contain highly specific harmful information about biological threats. Anthropic labels these two qualities "universal" and "detailed", and its Model Safety Bug Bounty Program on HackerOne looks for jailbreaks that have both.